**Stopping new files from reopening Claude automatically**

By default, opening Claude in a file with Claude for Excel, PowerPoint, or Word marks that file, through the `Office.AutoShowTaskpaneWithDocument` setting, so that Claude reopens with it. An admin can switch this default off without taking the feature away. Existing marks are not cleared: such a file still brings Claude back until a person opens it, disables the add-in setting **In this file**, and saves. The slug that changes the default, placed in the `disabled_features` configuration key, is `auto_open.default_on`.